**I just removed a host from `sshHostAllowlist` in our Claude Desktop configuration. That kills whatever Claude Code is running there with the host's AWS profile, right?**

Don't count on it. The three keys that keep Claude Desktop SSH sessions on Amazon Bedrock off a host's AWS profile are `sshHostAllowlist`, `claudeCodeProcessWrapperEnabled` and `inferenceBedrockAwsDir`, and they're meant for new sessions. To end a Claude Code engine that is already running, do two things yourself:

1. Stop its processes on the host.
2. Revoke its credentials in AWS.

Whichever of these keys you use, deliver them where users can't change them.